**`session_thread_id`, `agent_name` and `stop_reason` across SDK languages**

`session_thread_id`, `agent_name` and `stop_reason` are fields on session thread events in Claude Managed Agents (beta), and several SDKs spell them differently.

| Field | Java | PHP | C# and Go |
| --- | --- | --- | --- |
| `session_thread_id` | `sessionThreadId` | `sessionThreadID` | `SessionThreadID` |
| `agent_name` | `agentName` | `agentName` | `AgentName` |
| `stop_reason` | `stopReason` | `stopReason` | `StopReason` |

Java and PHP agree on the agent name and stop reason fields but differ in how they capitalize the thread ID's suffix.